Some developers may still need Console API access after their team moves Claude Code to Claude Enterprise. They don't have to give up one organization to join the other. The identity team keeps their IdP group mapped to the Console organization while also provisioning them in the Enterprise organization, which works because Claude Console and Claude Enterprise allow a user to be in both orgs at once.